**Q: What details get pulled out of each impact assessment during an ai-governance-legal policy sweep?**

Seven items. For every AI Impact Assessment (AIA) read in sweep mode, the `policy-monitor` skill of the ai-governance-legal plugin (anthropics/claude-for-legal) tells Claude to extract:

1. the use case approved
2. the description of the AI system
3. the deployment mode: assistive, augmentative or automated
4. the conditions imposed
5. the affected parties
6. the vendor used
7. any disclosure requirements to affected individuals

The sweep is the mode that scans saved outputs dated after the last sweep, and it compares the approved practices it extracts against current AI policy commitments and the use case registry.